OpenShell's prover, which decides whether a policy stays inside a ceiling, and its enforcer, which applies the policy, must read a policy the same way for Anthropic's openshell-policy quickstart to hold. One case where they did not was found by hand. `test_real_prover.py` pins the prover's answers, and `make enforce-check` samples the enforcer's. The architecture document proposes running a table of rule shapes through both, evaluating the enforcer's Rego at the pinned version as OpenShell's own `runtime_parity` test does. That would make agreement a gate for every upgrade.